**I keep one `state` string per customer and append their ID to `redirect_uri`. Any trouble with that in a Claude Platform OAuth pushed authorization request?**

Both habits conflict with the rules of Claude Platform OAuth (beta). `state` must be random and single-use, so generate a new value for each request, up to 2,048 characters, and check it on the callback.

`redirect_uri` must exactly match a redirect URI registered on your app and can be up to 2,048 characters. An appended ID breaks the match. The one exception is a local-development URI registered with an asterisk port, such as `http://localhost:*/callback`, which matches any port.

For a billing connection, set `scope` to `billing:attribution`, or to `billing:attribution offline_access` to also receive a refresh token.